**Which events every Zoom Video SDK web app should handle**

Five kinds of event are treated as essential in any application built on the Zoom Video SDK for Web: changes to the connection, to participants, to video, to audio and to screen sharing. That list comes from an event-handling guide that labels the five groups "Critical Events (Must Handle)". The guide ships inside the video-sdk skill of the Zoom plugin, which is one of the partner-built Claude plugins kept in the knowledge-work-plugins repository that Anthropic hosts on GitHub.